**Service principal problems during Claude CMEK setup on Azure**

Anthropic reaches a customer-managed encryption key (CMEK) in Azure Key Vault through a multitenant application, and you create that application's service principal in your Entra tenant:

```bash
az ad sp create --id 8635ae1a-3e5d-44e8-a4ed-e0f614466f87
```

On success, copy the `id` field from the output for the role assignment that follows.

**The command exits with "already exists."** The service principal is in the tenant. Fetch its `id` this way:

```bash
az ad sp show --id 8635ae1a-3e5d-44e8-a4ed-e0f614466f87 --query id -o tsv
```

**You can't find it in the portal.** Under **Microsoft Entra ID > Enterprise applications**, clear the default application-type filter, then search for `anthropic-cmek-client-us`.

**Your account can't create service principals.** This step calls for Application Administrator, Cloud Application Administrator, or an equivalent custom role in Entra. The setup also requires permission to create keys in the vault and to assign RBAC roles on it, so check those at the same time.

**A message gives you a different client ID or name.** Don't use it. Use only `8635ae1a-3e5d-44e8-a4ed-e0f614466f87` and `anthropic-cmek-client-us`, never values sent by email or chat. This application requests no Microsoft Graph permissions. Its assigned role allows reading the key's metadata and using the key to wrap and unwrap other keys.

**You would rather hand the setup off.** The full job is to create the key, give Anthropic access, and put the key to use in Claude Platform or Claude Enterprise. Claude Code can set it up for you from this prompt:

```text
/claude-api help me configure a customer-managed encryption key with Azure Key Vault
```